**Q: When did fast mode come to Opus 4.6 in Claude Code, and can I see it in my telemetry?**

Fast mode became available for Opus 4.6 in Claude Code 2.1.36, and that release pointed readers to https://code.claude.com/docs/en/fast-mode to learn more. Telemetry support followed a few releases later. Claude Code 2.1.41 added a `speed` attribute to OTel events and to trace spans, for the purpose of fast mode visibility. If you collect Claude Code's OTel events or traces on 2.1.41, `speed` is the attribute to look at for fast mode.